Sam, a site reliability engineer, has two wishes for Claude Code: keep chatting while a slow test suite runs, and have a dependency check happen every week without anyone starting it. He assumes both require setting up multiple agents.

Neither does. For the test suite, a background bash command runs one shell command without blocking the conversation, and it doesn't spawn an agent. For the weekly check, a cloud scheduled task runs a session on a schedule in the cloud, not in parallel on his machine.

Both features run without Sam driving each step, but they solve a different problem than splitting work across agents. If he later needs several tasks divided among workers, Claude Code's approaches for that are subagents, agent view, agent teams, dynamic workflows, and projects.